On Monday morning, a QA lead named Denise has three questions before the team meeting. Which builds are newest across the company's apps? How do the screens of the booking app connect to one another? Is anyone already running a device?

Connecting the Revyl plugin to Claude covers all three. According to Revyl's Claude marketplace listing, a connected user can list the organization's apps along with their latest builds, open the Revyl Atlas map of an app's screens and flows, and check which device sessions are running. Atlas is what Revyl calls a team's shared record of how its software behaves, and the devices are live iOS and Android cloud devices.

Denise signs in with her Revyl account, picks her organization, and asks Claude for each item in turn. The plugin's tools include `list_apps`, `list_device_sessions` and `open_revyl_workspace`.